Creation order matters in Claude Managed Agents (beta): the session comes last. An agent (model, system prompt, tools) and an environment (where the session runs) each return an `id` when they are created, and a session refers to both by those IDs. The Python SDK call that takes them is `client.beta.sessions.create`, which here also gets a `title` and returns the value later used as `session.id`.

```python
agent = client.beta.agents.create(
    name="Script Writer",
    model="claude-opus-5-6",
    system="You write short Python scripts.",
    tools=[
        {
            "type": "agent_toolset_20260401",
            "configs": [
                {"name": "web_search", "enabled": False},
                {"name": "web_fetch", "enabled": False},
            ],
        },
    ],
)
environment = client.beta.environments.create(
    name="script-env",
    config={
        "type": "cloud",
        "networking": {"type": "limited", "allow_package_managers": True},
    },
)
session = client.beta.sessions.create(
    agent=agent.id,
    environment_id=environment.id,
    title="First run",
)
print(session.id)
```